**Which EFS design choices need a conversation first?**

*Drafting the architecture for offering EFS on Claude Platform on AWS. Are there decisions I should raise with Anthropic before we start creating resources?*

Two options for Enterprise Frontier Safeguards (EFS) need that early conversation, on Claude Platform on AWS as well as Claude Models on Google Cloud (Anthropic managed):

- **One user profile for your whole application:** ask your Anthropic account team before you create any user profiles at all.
- **A customer's own bucket and key:** ask the account team for the steps before the customer creates anything.

In both cases the question comes ahead of the first resource. The first option pauses your own profile creation, while the second means telling the customer to wait until you have the steps.